**Claude Academy's youth mentoring diagram**

In Claude Academy's youth mentoring example, Claude draws an interactive theory-of-change diagram in chat, with boxes from program inputs through to graduation joined by color-coded arrows. Amber marks the links that rest on assumption more than on data. A legend distinguishes a weak assumption from stronger evidence. The diagram also offers follow-up buttons that ask what would break a link and what should be measured, along with a note to click any arrow to see its underlying assumption.